Several items add up in a request where Claude controls a desktop with the computer use tool: the tool definitions, the execution results you return, and each screenshot or zoom image, which counts as image input. Adding bash or text editor tools brings their separate token costs, and standard tool use pricing applies. To estimate the total before sending, call the token counting endpoint; for the exact number afterward, read the response's `usage`.